`./scripts/detect-breaking-changes` is a CI script in anthropic-sdk-ruby. It restores the release base's generated tests and `client_test.rb`, then re-runs `./scripts/lint` over them. Nothing in lint type-checks `test/`, so the script will not notice a removed or renamed method or keyword. The repository's CLAUDE.md therefore treats public-surface removals as a review item. Contributors deprecate first, with a forwarding alias plus `warn(…, category: :deprecated)`, and remove later, in step with the other SDKs.